An editor at an outdoor gear shop has three chores before lunch: correct a product description, draft a blog post about winter hiking, and get an article into French. All of it lives in Agility CMS.

Each chore falls under `edit-content`, a skill in the Agility CMS plugin for Claude. The skill finds, creates, updates or translates content items in Agility CMS, such as blog posts, articles, products, authors or any list content. It is used when the user wants to draft new content or change existing content. The editor can ask Claude to find the product and update its description, to create the blog post as a new item, and to translate the article. The plugin does this work through the official Agility CMS MCP server, using the editor's own Agility account permissions.